**Q: What is a hook supposed to return in the TypeScript Agent SDK? I've seen one example return `{ async: true }` and another return a big object with decisions in it.**

Both are valid. A hook's return value in the TypeScript Agent SDK has the type `HookJSONOutput`, a union of two shapes:

```typescript
type HookJSONOutput = AsyncHookJSONOutput | SyncHookJSONOutput;

type AsyncHookJSONOutput = {
  async: true;
  asyncTimeout?: number;
};
```

The first example you saw is `AsyncHookJSONOutput`. Its `async` field must be the literal `true`, and `asyncTimeout` is an optional number. The larger object is `SyncHookJSONOutput`, which holds fields such as `continue`, `decision` and `hookSpecificOutput`. Your hook returns one shape or the other.